Kenji maintains a Windows app for panel discussions held over Zoom. An ordinary main view of the panel suits him, and he does not want to write drawing code for it, but the producer needs the keynote speaker popped out into one extra window. The Meeting SDK (Windows) skill in the Zoom plugin, from Anthropic's knowledge-work-plugins repository, describes the Hybrid approach for this case. It fits when a developer wants easy SDK rendering for the main view yet also needs raw frames for specific purposes, such as recording or one pop-out window. Hybrid combines SDK-drawn video with raw pixel data for selected users, and both parts can run simultaneously. Kenji initializes with `ENABLE_CUSTOMIZED_UI_FLAG`, creates an `ICustomizedVideoContainer` for the main view, and then calls `createRenderer()` and `subscribe()` for the keynote speaker. Raw frames begin only after `StartRawRecording()`, and he renders them in the pop-out window himself.